**Does Anthropic name specific cases where I shouldn't use the SDK tool runner for a Claude API agent?**

Yes. The tool runner (beta) is the SDK helper that calls the API, executes your tool functions and feeds results back, and it is the default for custom-tool agents on the Messages API. Anthropic's tool runner documentation recommends a manual agentic loop, one you write yourself, for three needs:

1. **Human-in-the-loop approval**, where a person signs off before a tool runs.
2. **Custom logging.**
3. **Conditional execution**, where your code decides whether a requested call goes ahead.

Separately, async tools (slow calls answered right away with `status: "running"`) require a manual loop because the runner doesn't support them, and in Rust you use the manual loop as well.